**Overriding rate limits in a workspace**

A workspace's rate-limit overrides can be set, or cleared, through the Claude API for one rate-limit group per call. The request is `POST /v1/organizations/workspaces/{workspace_id}/rate_limits/{rate_limit_id}`. It extends the path of the `GET` call that lists a workspace's rate limits by adding a `rate_limit_id` segment. In the Organization endpoints of the Claude API, this override call is named Set Workspace Rate Limits.